**Q: I handle payments for our company's Claude API account. Is a bank transfer an option, or do we have to put everything on a card?**

That depends on how the account is billed. For API accounts on monthly invoicing, Anthropic accepts ACH bank transfers as a payment method. The ACH option comes in addition to credit cards and debit cards, which Anthropic accepts for all purchases. So if your Claude API account is on monthly invoicing, you can pay by ACH transfer or by card. If it isn't on monthly invoicing, use a credit or debit card. Third-party payment processors such as PayPal and Venmo aren't accepted in either case.